Before Claude picked up an imported session for the first time, Claude Desktop began asking for a single confirmation labeled Trust and resume. The prompt arrived on 2026-08-13 in v1.30096.1 and reached sessions that had been imported earlier, not just new imports. It was a change to `claudeAiImport`, the import feature for third-party (3P) deployments.